**Q: First run of the Long-Horizon Coding Agent demo, and my issue went to `agent-complete` in about five seconds. That means it worked, doesn't it?**

A: That speed is a cue to debug. The deployment checklist in LEARNINGS.md of Anthropic's archived anthropics/riv2025-long-horizon-coding-agent-demo repository says that on the first run you should watch for the `agent-building` label to persist beyond 30 seconds. If the label instead flips to `agent-complete` within 7 seconds, the checklist sends you to the debugging tip in Part 2 of LEARNINGS.md. Both are GitHub labels created during repository setup, `agent-building` in yellow and `agent-complete` in green, and you watch them after triggering the "Agent Builder" workflow.